The Bitsight MCP server, which connects Claude to an organization's Bitsight data and the full Bitsight API, includes API discovery among its key capabilities. Through it, Claude can list the API groups, list operations, search operations, and read full OpenAPI schemas. The server is offered through the Bitsight plugin in the Claude marketplace.